**Switching off agent-written workflow scripts on your server**

If a self-hosted Claude Managed Agents server should no longer offer dynamic workflows (beta), which are on by default, edit the YAML settings file. `.env` is the wrong place for this. Add `enabled: false` under `workflows:` and apply the change:

```yaml
workflows:
  enabled: false
```

Expect workflow runs that were open beforehand to keep going. Each one stops only when it finishes or when you end it.